An agency developer has two requests on his desk. One client wants an agent that looks up competitors' published prices online. Another wants a general office assistant with no fixed duties, and he is tempted to give both agents internet access just in case.

The Claude Managed Agents toolset includes `web_fetch` and `web_search`, and they should have `enabled: true` only when the job as described needs the web. The price lookup qualifies. A general-purpose or open-ended job keeps them off, and he tells that client how to switch them on.

In the TypeScript SDK, the price agent's entry in the `tools` array of `client.beta.agents.create` reads:

```typescript
{
  type: "agent_toolset_20260401",
  default_config: { enabled: true, permission_policy: { type: "auto" } },
  configs: [
    { name: "web_fetch", enabled: true },
    { name: "web_search", enabled: true },
  ],
}
```

The office assistant uses the same shape with `enabled: false` on both.